The sales team at a furniture maker has Claude's chat and Cowork running in the combined mode. Their systems analyst wants to know, for one connector, how much of yesterday's use happened in conversations and how much in sessions.

`BetaAnalyticsConnectorChatCoworkUnifiedMetrics`, in the Claude API's beta organization Analytics API, describes a connector's use in Chat and Cowork unified on one day. It keeps the two kinds of use apart: `chat` holds the connector's use in chat conversations, and `sessions` holds its use in Cowork sessions. The analyst reads the two parts side by side.

He also notes the condition on two related types. `BetaAnalyticsConnectorChatCoworkUnifiedChatMetrics` describes a connector's use in chat conversations, and `BetaAnalyticsConnectorChatCoworkUnifiedSessionsMetrics` its use in Cowork sessions. Both cover use recorded while members had Chat and Cowork unified turned on.